# Worked example: templates for two teams in the Claude Office add-in

An admin wants one team to get a Linear MCP server and another team a Jira one in the Claude Office add-in. The bootstrap guide in Anthropic's claude-for-msft-365-install plugin places this case with a bootstrap endpoint, the admin-hosted HTTPS handler that returns per-user JSON. Extension attrs, which are flat per-user strings, suit token rotation or region overrides and would be less work if only `gateway_token` varied, but `mcp_servers` is structured config.

**Separating the teams.** The admin first considers putting a `{{key}}` template in `bootstrap_url` so that each team reaches a different address. That fails, because `bootstrap_url` is used exactly as written and the braces stay literal. Templates expand only in the `url` and `headers` values of an `mcp_servers` entry. The handler instead tells users apart by the Entra token that it validates.

**Reusing a token.** Suppose one entry's `headers` value contains `{{gateway_token}}`, and `gateway_token` is already set as an extension attr. The add-in substitutes against a merged chain of manifest params, then extension attrs, then the bootstrap response, each overriding the last. The template therefore resolves from the attr without the handler repeating it. If the manifest also set `gateway_token`, the attr would win; if the response set it too, the response would win.

**A connector disappears.** Later one team reports that its connector is absent and that no error appeared. The admin finds the key misspelled inside the braces. When a `{{key}}` has no value, whether from a typo or because the key was never set anywhere, the add-in skips that connector silently. For that reason the guide says to check templates first whenever a connector is missing.